**Q: I've seen Claude Managed Agents described as "brain, hands, session." Am I right that the brain means more than just the model?**

Yes. According to the launch-your-agent skill (GitHub repository anthropics/launch-your-agent), Anthropic's engineering blog frames the Claude Managed Agents architecture in those three parts, and the brain is the model plus its harness. The harness covers the system prompt, the decision logic and tool routing. The hands are the sandboxed execution environment. The session is the persistent event log of everything that happened. The skill says its own constructs sit on top of this brain / hands / session framing one-to-one.